# Decision guide: the `CLAUDE_CODE_NEW_*` switches in Claude Code

Four Claude Code environment variables share the `CLAUDE_CODE_NEW_` prefix. Three choose between earlier and rewritten display code, while the fourth changes a command.

| Variable | `0` | `1` | Minimum version |
| --- | --- | --- | --- |
| `CLAUDE_CODE_NEW_RENDERER` | Opt out of the rewritten terminal renderer | Opt in | v2.1.326 |
| `CLAUDE_CODE_NEW_PAINTER` | Earlier painting code | Rewritten painting code | v2.1.341 |
| `CLAUDE_CODE_NEW_VIRTUAL_LIST` | Earlier scrolling code | Rewritten scrolling code | v2.1.341 |

**You suspect the rewritten renderer of a display fault.** The renderer is rolling out, and setting `CLAUDE_CODE_NEW_RENDERER` to `0` lets you check whether the fault goes away without it.

**You want the rewritten renderer with the older painting.** `CLAUDE_CODE_NEW_PAINTER` selects painting code within the rewritten renderer that `CLAUDE_CODE_NEW_RENDERER` turns on, so pair the two:

```bash
export CLAUDE_CODE_NEW_RENDERER=1
export CLAUDE_CODE_NEW_PAINTER=0
claude
```

**Your concern is how the conversation scrolls.** `CLAUDE_CODE_NEW_VIRTUAL_LIST` picks the code that scrolls the conversation in fullscreen rendering, the research preview display mode.

**You want a say in what `/init` creates.** Set `CLAUDE_CODE_NEW_INIT` to `1`, which concerns project setup rather than display. The `/init` command then runs interactively: before it explores your codebase or writes anything, it asks which files to generate, including CLAUDE.md, skills, and hooks.

```bash
export CLAUDE_CODE_NEW_INIT=1
claude
```